A proof might invoke "Fourier decay ⇒ bound" for a pointwise estimate although the cited decay theorem requires curvature that holds only on average. The words match, yet the theorem does not fit. The remedy is to spell out what the argument needs (pointwise? for all x? with what uniformity?) next to what the citation delivers, checking pointwise vs averaged, uniform vs a.e., and finite vs asymptotic. The comparison may reveal a real gap or close one when the weaker version suffices. Anthropic's math-olympiad plugin names this Pattern 10, "Same keywords, different theorem".